A comic book publisher scans back issues and asks Claude to build a character index, ideally from 250 page images at once. The developer wants to know how many images one call can carry.

A single Claude API request can include up to 600 images or PDF pages. For models with a 200k-token context window, the limit is 100. The 250 scans are within the 600 limit, which covers models with the 1M-token window that most Claude models have. On a 200k-token model they need at least three requests. A second limit also applies: a request with many images or large documents might reach request size limits before the token limit. High-resolution scans can therefore be too large to send together even when the image count and the tokens both fit, and smaller batches solve that.